A value of zero for absorbance at 280 nm means not measurable when the figure is computed from Trp and Tyr content for a 1 mg/ml solution. This is one of the miscellaneous descriptors that the Binder Gauntlet back-tests compute for reference proteins, next to lysine count and helix-favouring residue share. The instability index is there as well, though the page includes it only because people ask for it and does not claim that it discriminates. Length, molecular weight and binder-side buried interface surface form the size-and-interface group.